Suppose the handoff from a quality finding to sourcing shrinks from two weeks to two days while the investigation before it continues to take a week. A single combined duration would not reveal which of the two halves improved. This hypothetical case is how Anthropic's claude-for-manufacturing plugin justifies measuring Chain 5 in two segments, a choice called deliberate rather than an accounting nicety in the supplier-caused flag contract.